# Glossary: Names That Appear in Claude Files API Code (TypeScript)

The entries below cover the identifiers that a developer meets when uploading a file to the Claude Files API with `@anthropic-ai/sdk` and then using it in a Messages API request.

**`toFile`.** A named export of `@anthropic-ai/sdk`, imported with `import Anthropic, { toFile } from "@anthropic-ai/sdk"`. It wraps a stream so that the stream can be uploaded, and it is awaited. The MIME type goes in the third argument:

```typescript
const file = await toFile(fs.createReadStream("report.pdf"), undefined, {
  type: "application/pdf",
});
const uploaded = await client.files.upload({ file });
```

**`id`.** A field on the object that `client.files.upload` returns. It is the file ID, and it is the value that later requests pass as `file_id`.

**`size_bytes`.** Another field on the same returned object. It gives the size of the file in bytes.

**`expires_at`.** The field that tells when a file expires. For requests made through `client.files` with no beta header, a file that has no expiry shows `null` here. Requests that send the older `files-api-2025-04-14` beta header behave differently: they get the field back only when an expiry was set.

**`document`.** The content block type that carries an uploaded file into a message. PDFs and text documents both use it.

**`source`.** The property of a `document` block that says where the content comes from. For an uploaded file, its `type` is `"file"` and its `file_id` holds the ID from the upload:

```typescript
{
  type: "document",
  source: { type: "file", file_id: uploaded.id },
}
```

Note that the ID has two names depending on where it appears: `id` on the upload result and `file_id` inside `source`.